**When a person carries the credentials**

Someone on your team reveals a token in the Claude Console, guards it as a secret, creates a CA certificate, registers that certificate, and loads two secrets into the software running in your network: the token and the server certificate. The token comes from the eye icon beside **Token** on the tunnel's detail page. That sequence is the manual flow for MCP tunnels, used whenever programmatic access through Workload Identity Federation is not set up. The feature is in research preview on Claude Platform.